Filtering the list of spend limits by workspace reached the Anthropic CLI (`ant`) on 2026-10-21 through a `workspace_id` filter, alongside a scope type called `usage_tier`. Upgrading to get them also meant taking on a breaking change, namely support for the new API version `2026-10-21`. All three changes belonged to the release numbered 2.0.0.